# Textbook passage: key scope and the shape of a Python client

The scope of a Developer API key, the secret that authenticates calls to Claude, decides how much a Claude Python SDK client must be told. Personal and service account keys are scoped either to one workspace or to the organization.

With a key scoped to one workspace, supplying the key is enough. `client = Anthropic()` picks it up from the `ANTHROPIC_API_KEY` environment variable, and `client = Anthropic(api_key=key_from_your_secrets_manager)` accepts a key that the program has loaded from a secrets manager. In neither case does the key belong in source control, in client-side code or in a prompt. The `anthropic-workspace-id` header, which names a workspace, is optional for such a key. Sending it is allowed only with the key's own workspace, and a different ID produces a 404 `not_found_error` because that workspace lies beyond the key's reach.

A key scoped to the organization works in several workspaces, so the header becomes mandatory on every Claude API request. Omitting it yields a 400 `invalid_request_error` that suggests adding the header or switching to a workspace-scoped key. Admin API requests follow the opposite rule: they refuse the header, so it is left off them.

A program that always targets one workspace can set the header once, on the client:

```python
workspace_client = Anthropic(
    default_headers={"anthropic-workspace-id": "wrkspc_01AbCdEfGhJkLmNpQrStUvWx"},
)
```

A program that chooses the workspace for each call passes it with the request:

```python
client = Anthropic()

message = client.messages.create(
    model="claude-opus-5-6",
    max_tokens=1024,
    messages=[{"role": "user", "content": "Hello, Claude"}],
    extra_headers={"anthropic-workspace-id": "wrkspc_01AbCdEfGhJkLmNpQrStUvWx"},
)
```

`default_headers` covers every request from that client, while `extra_headers` affects only the call it appears in.